**Claude Code release manifest: `manifest.json`**

```text
https://downloads.claude.ai/claude-code-releases/{VERSION}/manifest.json
```

This manifest lets you manually download the correct Claude Code binary. It helps when a Linux system that uses glibc as its C library has received the musl variant instead. The other remedy for that mismatch is to remove the installation and reinstall. The problem should also be reported as a GitHub issue at github.com/anthropics/claude-code/issues, with the output of these two commands included:

```bash
ldd --version
ls /lib/libc.musl*
```